**Doesn't Claude generate the vectors in the Cookbook's Pinecone RAG example? I was looking for that call in the `anthropic` library.**

In that example the vectors come from Voyage AI, and Claude's part is answering questions with the retrieved information. The February 2024 Python notebook on retrieval-augmented generation (RAG) sets up a Voyage client and calls its `embed` method with the `voyage-2` model:

```python
import voyageai

vo = voyageai.Client(api_key=VOYAGE_API_KEY)

texts = ["Sample text 1", "Sample text 2"]
result = vo.embed(texts, model="voyage-2", input_type="document")

print(result.embeddings[0])
print(result.embeddings[1])
```

`vo.embed` takes a list of strings and returns the embeddings, the numeric vectors representing each text, in `result.embeddings`. The vector for the first text is `result.embeddings[0]`, and the second text's is `result.embeddings[1]`. `VOYAGE_API_KEY` holds a free Voyage AI key.